As a shortcut, someone on a car rental company's damage-report team pointed the Claude client at the token file that their EKS pods already use for AWS. It is the wrong token for the job.

That file comes from IAM roles for service accounts (IRSA). When a Kubernetes ServiceAccount carries the following annotation, the EKS pod identity webhook automatically projects a token with `aud: sts.amazonaws.com` and exposes its path as `AWS_WEB_IDENTITY_TOKEN_FILE`:

```yaml
apiVersion: v1
kind: ServiceAccount
metadata:
  name: inference-worker
  namespace: inference
  annotations:
    eks.amazonaws.com/role-arn: arn:aws:iam::123456789012:role/inference-worker
```

The IRSA token is for AWS role assumption and AWS API calls. Workload Identity Federation, which exchanges an identity token for Claude API access, needs a different one. The team should project a second service-account token with `audience: https://api.anthropic.com`, mount it at a dedicated path, and let the Anthropic SDK read that file.